"Retrieval Augmented Generation," abbreviated RAG, is the fifth module of the Claude Academy course "Claude with Google Cloud's Vertex AI." After an introduction, it covers text chunking strategies, text embeddings, the full RAG flow and the implementation of that flow. The remaining lessons deal with BM25 lexical search, a multi-index RAG pipeline, reranking results and contextual retrieval.